Field service teams that look after robotic fleets and other complex equipment are the users of a service knowledge platform that can be connected to Claude. Teams browsing Claude's marketplace on claude.com will find a connector for this platform, which lets Claude read their tickets, equipment records, procedures and manuals. The platform, and the connector's listing, carry the name Motherboard.